`<ORGANIZATION_UUID>` in the Azure Key Vault commands for Claude's customer-managed encryption keys (CMEK) stands for your Anthropic organization ID. The value is the UUID with no `org_` prefix, written in lowercase in the key's organization tag, `anthropic-org-<ORGANIZATION_UUID>=true`. You can copy it from the Organization page in the Claude Console (platform.claude.com/settings/organization) or from **Organization settings > Organization and access** in claude.ai. The person who creates the key needs this value.